Expired Developer API keys on Claude Platform are finished for good. Any request made with one returns a 401 `authentication_error`, and deleting the key is the only action left, since it can't be turned back on. To restore access, create a new key in the Claude Console. Anthropic sends the key's creator an email before expiration if the key lasts at least 3 days, a threshold that the 7-day and 30-day presets meet.